**Q: Claude's knowledge stops at whatever it was trained on. How are developers supposed to get around that?**

The feature built for this is tool use. Claude on its own has no access to current information, and tool use fixes that by setting up a structured way for Claude to request fresh information and receive it from your application. When a question depends on something current, Claude issues a request describing the data it needs. Your application gathers that data and hands it back, and Claude then answers with up-to-date material in addition to its training knowledge.